Helen maintains a museum's collection database and wants Claude to summarize catalogue entries. She has seen prompts with angle-bracket labels around blocks of text, and she has spent an hour searching for the approved list of label names so that she doesn't pick an invalid one.

She can stop searching. Those labels are XML tags, and their names in a prompt for Claude do not need to follow any official XML specification. The author of the prompt is free to create custom names that describe the enclosed content, such as `sales_records`, `data` or `records`. More specific names generally work better than generic ones, so Helen makes up a name that says exactly what she is inserting:

```
<catalogue_entries>
{catalogue_entries}
</catalogue_entries>
```